**Going from Claude Opus 5.5 to Claude Opus 5.6 looks like a one-line change. Is there anything outside the request body that could make it fail?**

Yes: data retention. Claude Opus 5.6 is a Covered Model, and it requires 30-day data retention unless your organization is eligible to use it with zero data retention (ZDR). On the Claude API, a request that doesn't meet the requirement returns a 400 error, even when its parameters are valid. This counts as a breaking change because Claude Opus 5.5 isn't a Covered Model. Neither are Claude Opus 4.1 through Claude Opus 5, or Claude Sonnet 5, 5.5 and 5.6. Find out which retention arrangement your organization has before you change the model ID.